Priya, an associate at an advisory boutique, types "value this company for me" into Claude and gets back something that misses what her managing director asked for. Her firm has access to Claude for Financial Services Skills, specialized tools for financial analysis, research and document creation. They are in research preview and open only to Claude for Financial Services users who sign up on the waitlist and are granted access.

The fix lies in her prompt. A best practice for these Skills is to be specific about requirements, which means clearly stating three things: the company name, the type of analysis, and any particular parameters needed. Priya rewrites her request:

```
Build a comps analysis for ABC Corp with five public peers. Include valuation multiples and operating metrics for each peer.
```

The company is ABC Corp, the analysis is comps (peer benchmarking), and the parameters are the peer count and the metrics.